**Pairing session: looking up a response property that has no getter**

Two engineers are working on a Java tool that calls the Claude API through the Anthropic Java SDK. One of them needs a response property named `secretProperty` that is undocumented.

**Ines:** `Message` has no accessor for it. Is the value gone?

**Tomas:** No. Undocumented response properties come back from `_additionalProperties()`, which returns a `Map<String, JsonValue>`. You fetch yours by name with `get(...)`.

**Ines:** Then what are methods like `_id()` for?

**Tomas:** An underscore-prefixed method gives you that property's raw JSON value as a `JsonField`, so `_id()` returns a `JsonField<String>`. For your case the map is the way in. To branch on the JSON type, hand the `com.anthropic.core.JsonValue` a visitor. With `client` and `params` already built:

```java
JsonValue value = client.messages().create(params)
    ._additionalProperties()
    .get("secretProperty");

String kind = value.accept(new JsonValue.Visitor<>() {
    @Override
    public String visitNull() { return "null"; }

    @Override
    public String visitBoolean(boolean value) { return "flag"; }

    @Override
    public String visitNumber(Number value) { return "number"; }
});
```

**Ines:** So `accept` hands back whatever the matching method returns, a `String` here. What if the property turns out to be text?

**Tomas:** As written, you get an exception. The visitor also defines `visitMissing`, `visitString`, `visitArray` and `visitObject`. Every method you skip delegates to `visitDefault`, whose default behavior is to throw.

**Ines:** I'd rather print "other" than crash.

**Tomas:** Override `visitDefault`, and all the unimplemented methods will land in your version.